**`CLAUDE_CODE_DISABLE_BOOT_IDLE_REPORT`**

`CLAUDE_CODE_DISABLE_BOOT_IDLE_REPORT=1` changes how the Claude Code self-hosted runner releases a resumed session that has nothing to run: it uses the `--startup-timeout-min` limit instead of a shorter `--release-idle-session-min` limit. The `ready_idle_sessions` metric then stays at `0`. The variable is unset by default, environment-only, and requires Claude Code v2.1.337 or later. Self-hosted environments, where runners execute cloud sessions on your hosts, are in public beta on Team and Enterprise plans.